**Q: So I maintain a little connector for my team, and I'm about to rename a few of its tools. When will Claude Desktop notice the new names? We use a third-party deployment, if that matters.**

It does matter, because a change for third-party deployments, where Claude Desktop is deployed with a third-party provider, covered this case. Version 18.35363.2 (2026-12-04) changed connector calls so that, after a connector renames its tools, your next message usually picks up the new names.

After you ship the rename, send a new message and see whether the new tool names are in use. Keep the word "usually" in mind: the release described what happens in most cases, not a guarantee for every message after a rename.